**How do I stop giving one customer ZDR?**

*Question:* We run a product on the Claude API, and one end customer that Anthropic approved for zero data retention is routed through our ZDR workspace. We want to stop offering it to them. What's the procedure?

*Answer:* There are two actions, and the order matters. First, tell the end customer that you're going to stop offering them zero data retention (ZDR). Second, move their requests from the workspace with ZDR to your workspace with 30-day retention, which is the one you use for all end customers that Anthropic hasn't approved. The notice comes before the traffic change, so don't reroute the requests and inform the customer afterward.